**I assumed the PR write-up from `/claude-api hillclimb` would replace the HTML report and include the transcripts. It doesn't?**

No, it is a companion to `report.html`, not a replacement. A `/claude-api hillclimb` run, which iteratively improves a Claude-powered app against an eval, ends with a short text report in addition to the regenerated HTML file.

Where the text report lands depends on what you asked for. If you want a PR, it goes in the PR description. Otherwise it is written as a markdown file. In both cases it points to `report.html` for per-case detail and for transcripts (with the full viewer) or trace files (with the lite builder), rather than duplicating them inline.